One user request can spawn many subagent conversations on the Claude API, and a long session can include many Workflow calls, each starting its own batch. If a plan runs away, your quota is what gets consumed. The defense is to count launches across the entire session and decline to go past a fixed maximum. Production harnesses built from Claude's orchestration mode example typically add this safeguard, which is called budget enforcement.